**I assumed a big plan with lots of accounts and tax wrinkles would blow through the context limit. Should I split it into separate chats?**

Context limits aren't a reason to split it. For complex financial plans with many accounts, tax considerations and interdependent variables, Claude running a financial stress test with Claude Opus 5.5 handles longer-running analysis without hitting context limits.

It does this by spinning up sub-agents that model different scenarios in parallel. Once they have done their parts, it synthesizes the results. Keeping the documents together also helps, because Claude Opus 5.5 looks for interactions across the full set before it builds the model.